**Python picked up my settings with an empty constructor. Java equivalent?**

*I prototyped with `AnthropicGoogleCloud()` in Python, and it found my login and project by itself. Production is Java. How do I get the same for Claude Models on Google Cloud (Anthropic managed)?*

Call `GoogleCloudBackend.fromEnv()`. In the Java SDK, that method reads Application Default Credentials (ADC), Google's standard credential lookup, along with the environment variables for four settings:

* Project ID: `ANTHROPIC_GOOGLE_CLOUD_PROJECT`, then `GOOGLE_CLOUD_PROJECT`
* Location: `ANTHROPIC_GOOGLE_CLOUD_LOCATION`
* Workspace ID: `ANTHROPIC_GOOGLE_CLOUD_WORKSPACE_ID`
* Base URL: `ANTHROPIC_GOOGLE_CLOUD_BASE_URL`

An unset location defaults to `global`, which is where it should stay. An unset base URL is derived from the project, location, and workspace ID.